Error handling for a mistyped file ID or a repository that cannot be reached belongs around the call that creates the session. Claude Managed Agents (beta) resolves a session's attachments at creation time, so these problems show up on `client.beta.sessions.create` in the TypeScript SDK instead of interrupting the agent mid-run. The attachments can be files, GitHub repositories or memory stores, and together they are called session resources.